**Two requests in one message**

"Pull Anthropic's permissions and disconnect the project," reads a note to a developer at a bike-share operator. The Google Cloud project had been linked in Anthropic's Verification Portal, and the note treats both jobs as one. On Claude Platform they are separate.

Pulling the permissions means revoking verification access, which for Google Cloud is read-only access to the project's basic details and its IAM policy. The team can remove it without asking anyone, at any time. The project remains linked afterward. Like an AWS account in the same state, it can't be refreshed until the access is granted again.

Disconnecting means unlinking, and the developer can't do that alone. The request goes to the company's Anthropic account team or to Anthropic support.